A gap in Claude API OpenTelemetry traces stays a gap when it comes from a period in which the destination was turned off. The API discards that destination's spans during the period and doesn't deliver them once export resumes. The API itself switches a destination off after a `3xx` redirect from the endpoint, or after 24 hours in which every delivery failed. The Claude Console shows such a destination as **Disabled**.